One slider running from airy to compact, scaling everything proportionally, is the idea behind a dashboard density playground. Related ideas include deriving secondary, accent and surface colors from a chosen primary hue (a color palette generator), tuning base size, ratio and line heights across h1-body-caption (a typography scale), and adjusting sidebar width, content max-width, header height and grid (a layout builder). All four appear as example topics in the design-playground template, part of the Playground plugin's playground skill in the GitHub repository anthropics/claude-plugins-official.